**Can I count tokens ahead of time in a Managed Agents setup?**

*I'm building on Claude Managed Agents and assumed I could get a token count there before kicking off work. Where's the option?*

There isn't one. Token counting, the Claude Platform feature that estimates how many input tokens a message contains before you send it, is not available with Managed Agents. It is offered through the Messages API instead.

With the Messages API, you pass the same structured inputs you would use to create a message, such as a system prompt, messages, tools, and base64-encoded images or PDFs. The response gives the total as `input_tokens`. Treat that number as an estimate, since the actual count when creating a message can differ by a small amount.